**All my gateway's routes live under paths. Does Claude Tag need anything at the bare root address?**

Yes. The connection check, the console's one-time test when you connect a gateway, needs a route at the address itself, with no path. That route must answer an empty `POST` by verifying the identity token and reporting whether the token's subject is accepted: 2xx if it is, 401 or 403 if not. It should do nothing else.

Agents (Claude's identities in individual Slack channels) normally call a path. The root route exists for the connection check, and an agent that calls it gets the same accept-or-reject answer. Anthropic's sample gateway calls this its readiness route.